When people at a company on Claude Enterprise work in chat, projects, Claude Code and other Claude products, a report on one product shows only part of the activity. Organization-wide engagement, adoption, and cost data across those products is available programmatically to anyone holding an Analytics API key created in claude.ai. The interface that returns it is the Claude Enterprise Analytics API.